Grep and Glob rows and the Open diff action were improved in the new look, the newer interface of the Claude Code VS Code extension, in version 2.1.336. Files found by the Grep and Glob tools open as links under their row, and the counts say what they count. Open diff shows a finished edit in the diff editor with the whole file.